**Confirming a mod loaded, or switching it off**

After Claude writes a mod (an event-handling plugin for Claude Code v2.1.287 or later), you may want proof that it loaded, or a way to disable it. Both are in one place, a tab that lists the mod and lets you turn it off. To get there, enter `/plugin` at the Claude Code prompt, then keep pressing the Tab key until **Installed** is the selected tab.